**How can a developer get more notes between tool calls?**

Users watching a file-migration agent on Claude Opus 5.5 may want to hear more often what it has found and what it will check next. The direct remedy on the Claude API is to ask: the developer writes a request for progress updates into the system prompt. Progress updates, a beta feature, are those brief between-call notes, and they arrive as `thinking` blocks on Opus 5.5 and the other supported models. Claude can still skip the note before any given call, so the interface should handle tool calls that come with none.